Forty failed cases show up on the dashboard of a pest control advice tool built on the Claude API, and the developer starts rewriting the prompt to fix all forty. A look at the logs reveals that several runs never finished and others crashed in the test script.

One failure rate hides causes that need different responses. The `/claude-api hillclimb` workflow, used to improve an app against a fixed eval, adds a failure taxonomy to its final report whenever zero scores have mixed causes. The taxonomy gives separate counts for:

- refusals
- harness or serving errors, the harness being the code that runs the eval
- timeouts
- genuine capability misses

Only the last group shows the model attempting the task and getting it wrong. A safety refusal is not a capability failure, and an attempt killed by the harness is neither.